# Identity and activity fields in a project row

Each row in the `data` array returned by the Claude API's Get Chat Project Usage endpoint names its project with `project_id`, a tagged identifier such as `claude_proj_...`, and `project_name`. Three counts describe activity:

- `message_count`: messages sent in the project on the requested day.
- `distinct_user_count`: distinct users on that day, or an exact distinct count over a requested date range.
- `distinct_conversation_count`: distinct conversations, null on aggregated rows where a distinct count cannot be computed.

Access needs a Claude Enterprise plan and a key with the `read:analytics` scope.